**Datadog tracing header and `ant` installation steps**

For API tracing with Datadog, the Console sends a header written as:

```
dd-llmobs-enabled: true
```

Since Claude Code 2.1.314, the Datadog setup in one of its skills sends that header too. The same skill no longer lists an outdated macOS `xattr` step when it explains how to install `ant`. The skill in question is `/claude-api`.